**Scheduled tasks for data room diligence**

A scheduled task in Claude Cowork can re-run a skill, such as a custom `/data-room-review` skill saved from a diligence task. Open Scheduled in the sidebar, or ask Claude:

```
Set up a scheduled task that runs daily at 7am during the diligence window: re-run /data-room-review against the connected data room, update the document index and issues list, and note what's new since yesterday at the top.
```

If the task uses a folder on your computer, keep the computer on and awake with the Claude desktop app open.